A person whose account was deactivated in a Claude government organization can get access back if the organization's directory still holds an active entry with the same email address. To prevent this, check whether the directory lists the person whenever you end their access. If it does, deactivate or remove the entry there too, alongside selecting **Deactivate** in the **…** menu of their card on the **Users** page of the organization admin portal.